**Q: Does Anthropic publish any IPv6 addresses, and in which direction?**

It lists one IPv6 range, and that range is inbound:

```text
2607:6bc0::/48
```

Inbound is meant from Anthropic's side, so this is a destination that your network connects to when it reaches the Claude API, Claude Console or claude.ai. If your network restricts outgoing traffic, allow connections to it. API requests on Claude Platform on AWS or Claude Models on Google Cloud (Anthropic managed) are not covered by it, because they go to the cloud provider's endpoint.

For the opposite direction, where Anthropic connects to your systems (an MCP server, for instance), the listed outbound ranges are both IPv4: `160.79.104.0/21` and `153.61.208.0/20`.